**Q: I figured charters were only for MCP working groups. Our interest group is sponsored now, so can we skip that?**

An interest group in the Model Context Protocol (MCP) project needs a charter too. Once the group is sponsored, its Facilitators, who lead it, organize the group and submit a charter the same way that the proposers of a working group do. For an interest group, the charter file goes under this directory:

```
docs/community/interest-groups/
```

The charter stays relevant after the group starts. Interest groups do not post the quarterly updates that working groups post, but they should keep their charter and member list current. Changes to the charter need approval from Core Maintainers and are recorded in its Changelog.